**Triggering `build-mcp-server`**

`build-mcp-server`, the entry skill of the `mcp-server-dev` plugin for Model Context Protocol (MCP) development, can be started in two ways once the plugin's skills are installed. It triggers on a natural-language request, so asking the agent to help build an MCP server is enough. A developer can also invoke it directly, using whatever skill-invocation syntax the agent provides.